During a handover, Ben, a freelance systems administrator, wants a quick terminal check of which service accounts belong to a client's workspace. He has no project set up and would rather run one command.

A single curl call to the Claude API's beta List Service Account Workspace Members endpoint does it:

```bash
curl https://api.anthropic.com/v1/organizations/workspaces/$WORKSPACE_ID/service_accounts \
    -H 'anthropic-version: 2026-10-21' \
    -H "Authorization: Bearer $ANTHROPIC_API_KEY"
```

Ben sets `WORKSPACE_ID` to the workspace's ID. Despite its name, the `ANTHROPIC_API_KEY` variable here must hold an OAuth access token with the `org:admin` scope, obtained from `ant auth login --scope org:admin` or a workload identity federation rule. An Admin API key is not accepted. The response lists up to 20 members by default, each with its `workspace_role`, and a `next_page` cursor that is null when nothing remains.